**Q: Our team uses Claude through a cloud provider. A colleague told me the MCP Tasks beta for Claude Managed Agents is only on the Claude API. True?**

Your colleague is mistaken. Anthropic's announcement of December 9, 2026 listed three places where MCP Tasks is in beta: the Claude API, Claude Platform on AWS, and Claude Models on Google Cloud (Anthropic managed). Availability there is for eligible models. The feature lets an MCP server run a long call as an MCP Task, a background job of up to 24 hours, while the agent in Claude Managed Agents keeps working. Your MCP server also has to support the MCP Tasks extension and protocol version 2026-07-28.